The k12-check-for-understanding skill in Anthropic's k12-teacher-skills repository sets requirements for distractors, the wrong answer choices in its formative math items, through a cross-cutting checklist. One distractor must be a prerequisite gap and one must be an on-grade confusion. No two rows may route alike, so different responses lead to different next steps. Every next step has to name a sub-skill, a representation, or a task type.